**Q: Is there an account switch or header for web fetch in the Claude Messages API? I sent a URL in my prompt with no tools and expected the page to be read.**

You turn web fetch on in the request itself, by adding a `web_fetch` tool to the `tools` array. That tool lets Claude retrieve the full content of webpages and PDF documents. Its settings live on the same entry: `max_uses`, `citations`, `max_content_tokens` and domain lists.

```json
{
  "tools": [
    {
      "type": "web_fetch_20250910",
      "name": "web_fetch",
      "max_uses": 5,
      "citations": { "enabled": true }
    }
  ]
}
```

The `type` selects the tool version. `web_fetch_20250910` is the basic one, and `web_fetch_20260318` is the latest. On Microsoft Foundry, deployments hosted on Azure support only `web_fetch_20250910`, while deployments hosted on Anthropic support all versions.